A graduate student in chemistry hears a labmate mention a plugin for Claude that has something to do with AI scientists. She remembers only that the phrase "AI scientists" was attached to it, and she wants to find the right entry before asking her labmate more questions.

The plugin that matches is ToolUniverse. It is listed in the Claude marketplace on claude.com, and its listing describes it with the tagline "Democratizing AI scientists with ToolUniverse." That wording is the listing's own description of the plugin, and it contains the phrase she remembered.

To confirm the match, she can open the page at https://claude.com/marketplace/plugins/tooluniverse and check that the name ToolUniverse appears with that tagline beneath it.